**Code review: a team runbook for Claude Code cloud credential errors**

The draft under review tells teammates what to run when Claude Code can't load credentials from Google Cloud's Agent Platform or from Microsoft Foundry:

```bash
# Google Cloud's Agent Platform
gcloud auth application-default login

# Microsoft Foundry
az login
```

**Comment 1, Agent Platform block.** The command is right, since it sets application default credentials, but a step is missing ahead of it. Someone who sees `Could not load the default credentials` should first confirm that `ANTHROPIC_VERTEX_PROJECT_ID` and `CLOUD_ML_REGION` are set in the shell. Please add that check and quote the error text so people can match it.

**Comment 2, Foundry block.** The draft presents `az login` as the only answer to `ChainedTokenCredential authentication failed`. It is one of two. Signing in with the Azure CLI lets the default credential chain find the account, and the other option is to confirm that `ANTHROPIC_FOUNDRY_API_KEY` is set.

**Comment 3, editors.** Nothing here covers the VS Code or JetBrains extension. If credentials work in a terminal and fail in the extension, the IDE process probably didn't inherit the shell's environment. Tell readers to define the provider variables in the IDE's own settings, or to launch the IDE from a terminal that has already exported them. The same note holds for Amazon Bedrock.

**Suggested revision:**

```bash
# Agent Platform: "Could not load the default credentials"
echo "$ANTHROPIC_VERTEX_PROJECT_ID" "$CLOUD_ML_REGION"   # both must be set
gcloud auth application-default login

# Foundry: "ChainedTokenCredential authentication failed"
# Confirm ANTHROPIC_FOUNDRY_API_KEY is set, or run:
az login
```